Late on a Thursday, an operations engineer named Ingrid is about to switch on a Zoom integration for her company's sales team. She has only a few minutes before the rollout, and she wants a quick list of checks to run now and a place to start if something breaks.

The partner-built Zoom plugin for Claude, in the GitHub repository anthropics/knowledge-work-plugins, includes a file for this. Its zoom-general skill, the background reference for cross-product Zoom questions, lists `RUNBOOK.md` under Operations. The file is a 5-minute preflight and debugging checklist for Zoom integrations, so it serves both before launch and while tracking down a failure.

Ingrid can find it beside the skill's `SKILL.md` in `partner-built/zoom-plugin/skills/general/`. If she needs to confirm configuration values, the same skill points to `references/environment-variables.md` for standardized `.env` keys and where to find each value.